**Most of my Claude integration has turned into plumbing: run a function, wrap its output, append messages, call again. Am I reinventing something?**

Probably. Claude Platform offers the tool runner, which is the recommended choice for most tool use implementations. It takes over the three chores you listed, automatically: executing the tools Claude calls, formatting their results, and managing the conversation.

Without it, each Messages API response with `stop_reason: "tool_use"` is yours to handle. That value means Claude is calling a tool that you need to run, so your code must find the `tool_use` blocks, run each tool, build `tool_result` blocks, and send a follow-up request. The recommendation covers most implementations rather than all of them, so a manual loop remains possible, but start from the tool runner.